The builder of a restaurant booking agent forces its reservation tool on each request, hoping to get well-formed input every time. He also wants Claude to weigh party size against open tables before it books.

These are two separate goals in the Claude API, and forcing works against the second. A `tool_choice` of `any` or `tool` under adaptive thinking, where supported, yields a response that starts with the call and has no thinking block.

To leave room for reasoning ahead of the call, he sets `tool_choice` to `auto` and writes the trigger into the prompt, for example: "Call the reservation tool once you know the date, time and party size." For the guarantee on format, he turns to strict tool use or structured outputs, the features for guaranteeing the shape of the tool input or the answer.